**How artifact usage is billed by plan type**

Artifact usage in Claude is charged according to the plan. On Team and seat-based Enterprise plans, it comes out of each user's seat usage limits, which include session and weekly limits, and admins can buy usage credits for users who need more. On usage-based Enterprise plans, it bills from the organization's consumption at standard API rates, subject to organization, group, and per-user spend limits.